The Maven Bio MCP server, which stands behind the Maven Bio plugin in the Claude marketplace, authenticates every call, according to the plugin's listing. MCP is the Model Context Protocol. The listing also says the server enforces read-only access and response limits, and that users sign in with OAuth 2.1 against their existing Maven Bio identity.